**How many subagents can one Claude Code session start?**

*I run a very long session that delegates to subagents all day. A colleague said there's a limit on how many can be spawned in total. Is that true, and what do I do if I use it up?*

Your colleague is right. Claude Code 2.1.212 (July 17, 2026) added a per-session cap on subagent spawns to stop runaway delegation loops. The default was set at 200. You have two ways to deal with it. Running `/clear` resets the budget. Setting `CLAUDE_CODE_MAX_SUBAGENTS_PER_SESSION` overrides the default:

```
CLAUDE_CODE_MAX_SUBAGENTS_PER_SESSION=500 claude
```

This cap counts spawns over the session, which is a different measure from how many subagents are running at one moment.